Permissions in Claude Code are the rules that govern which actions Claude can take without asking. In manual mode, Claude asks before most actions that edit files, run commands or reach the network. In auto mode, the default for new terminal and VS Code sessions, Claude works without routine prompts, and a classifier checks actions such as shell commands and network requests. You can adjust permissions per project with the `/permissions` command or in settings.